**Turning on budget controls for the first time**

Wen, a site reliability engineer at a game studio, runs the company's Claude apps gateway and has been asked to put a ceiling on developer spending. She doesn't yet know where those ceilings get configured.

Spend limits in the Claude apps gateway need two setup steps: add the `admin:` block to `gateway.yaml`, then restart the gateway. After that, the gateway serves an admin API at `/v1/organizations/spend_limits` and enforces caps live on inference requests.

To create or update a cap, Wen sends a `POST` to that endpoint with `{scope, amount, period}`: whom the cap covers, how many USD cents, and over what period.

```bash
curl -sS https://claude-gateway.internal.example.com/v1/organizations/spend_limits \
  -H "x-api-key: $GATEWAY_ADMIN_WRITE_KEY" \
  -H "Content-Type: application/json" \
  -d '{"scope": {"type": "organization"}, "amount": "50000", "period": "monthly"}'
```